Server tools on the Claude API are tools that Anthropic runs, so the developer's code does not execute them. Web search and web fetch are two examples. Five mechanics are common to the group: the `server_tool_use` block that records a call in the response, continuation of a turn after the `pause_turn` stop reason, turns in which server tools and client tools (tools your own code runs) are called together, Zero Data Retention (ZDR) eligibility, and domain filtering.